**Recipe: one Ruby method for adaptive and budgeted thinking**

Some codebases call both current and older Claude models through the Anthropic Ruby SDK. The two generations switch on extended thinking differently, but a single method can send the request and print the result if the caller supplies the setting.

```ruby
ADAPTIVE = { type: "adaptive" }
BUDGETED = { type: "enabled", budget_tokens: 4000 }

def ask(client, model, thinking, question)
  message = client.messages.create(
    model: model,
    max_tokens: 16000,
    thinking: thinking,
    messages: [{ role: "user", content: question }]
  )
  message.content.each do |block|
    case block.type
    when :thinking then puts "Thinking: #{block.thinking}"
    when :text then puts "Response: #{block.text}"
    end
  end
end

ask(client, :"claude-opus-5-6", ADAPTIVE, "Solve: 27 * 453")
```

**Choosing the constant.** Pass `ADAPTIVE` for Fable / Mythos 5/5.1/5.2, Opus 4.6+ and Sonnet 4.6+. Pass `BUDGETED` only for older models. Sending `budget_tokens` to Fable / Mythos 5/5.1/5.2, Opus 4.7+ or Sonnet 5+ returns a 400, because the field has been removed there. On Opus 4.6 and Sonnet 4.6 it is deprecated.

**Sizing the budget.** The value has a floor of 1024 and must be smaller than `max_tokens`. The figure 4000 satisfies both rules against 16000; a budget of 1000 would be too small, and 16000 would not be less than the limit.

**Reading the blocks.** Each `when` clause uses a Symbol because `.type` returns one. The reasoning lives in `block.thinking`; calling `.text` on a ThinkingBlock, or on any entry that is not a TextBlock, raises NoMethodError.